Not every file given to Claude has to arrive as tool output. A style guide that the user hands over expecting Claude to obey it fits in a user message. An instruction file nobody but the developer can change fits in a system message. A shared `AGENTS.md` or stored memory that others can edit, and that the user would not expect Claude to trust, is the case confined to `tool_result` blocks.